A freelance web designer named Tomás pays for a Claude Pro subscription and builds small shop sites for local businesses. A client has asked for a custom checkout script, and he would like Claude's help from the command line. He assumes that terminal coding help needs some different kind of account, so he hasn't tried it.

He can use Claude Code, Anthropic's tool for writing, reviewing, and shipping code with Claude in the terminal, with the plan he has. Claude Code can be used with a Pro plan, a Max plan, or an Ultra plan. If Tomás later moves from Pro to Max or Ultra, he stays on a plan that works with it. The Claude Help Center article to follow is "Use Claude Code with your Pro, Max, or Ultra plan."